A sales operations specialist manages the list of people her reps phone through Zoom, and she asks a contractor what permission an integration would need to change entries on that list.

The contractor checks the granular scopes reference in the Zoom plugin from Anthropic's knowledge-work-plugins repository, the file `skills/oauth/references/granular-scopes.md` that maps Zoom API endpoints to OAuth scopes. Under Zoom Auto Dialer there is one group, Prospect Management, and it lists a single scope:

```
zoom_auto_dialer:update:prospects:admin
```

It is an update scope with the `:admin` suffix. The reference shows no unsuffixed or `:master` variant for it and no other scope in Prospect Management, so this is the one string the contractor has to work from for that group.